By default Claude reads linked bank accounts in chats without asking each time, and a user on the web or Claude Desktop can change that from the message box. The "+" button there opens a menu with "Connectors," where Plaid, the bank-connection network, can be switched off and later switched back on. This control matters to people using Personal Finance, the US-only beta for Pro, Max, and Ultra plans.